To find out which analytics instrumentation a product already has, a user of the Product Tracking Skills plugin runs `/product-tracking-audit-current-tracking`, which inventories it. To get a plan for the tracking itself, one that takes positions and states its deltas explicitly, the command is `/product-tracking-design-tracking-plan`. The audit comes directly before the plan in the plugin's lifecycle.